Before building a Claude API message thread that summarizes itself automatically at a token threshold, check the model choice, because support is not universal. A supported model such as `claude-opus-5-6` works. The API rejects the request with a 400 error when the thread runs on Claude Haiku 4.5, Claude Sonnet 4.5, or Claude Opus 4.5 and carries the `compact_20260112` edit. That edit is the switch for threshold compaction, a beta feature used with the `compact-2026-01-12` header.